**Design note: running several Claude Code project threads against one local repository**

*Context.* A Claude Code project (public beta on Pro, Max, Ultra, Team, and Enterprise plans) runs its threads, one per task, in parallel. Some of our tasks must run on a developer's computer through Remote Control, which on Team and Enterprise plans an Owner has to turn on for the organization.

*Problem.* When two threads work in one local folder at the same moment, each can overwrite what the other changed. A git worktree, a separate working copy of the repository, avoids sharing the folder.

*Option A: isolate every thread at connection time.* From a terminal in the repository, on Claude Code v2.1.302 or later, run this and leave it running:

```bash
claude remote-control --spawn worktree
```

Plain `claude remote-control` makes the folder itself available. In a git repository, the added flag gives each thread there a worktree of its own.

*Option B: isolate one thread at approval time.* A developer requests local work by picking **Work locally** from the **+** menu in the project conversation (the desktop app calls it **Work in a local folder**), or by stating in the message that the task should run on their computer. If the folder isn't among **Folders Claude can use without asking** in **Project settings > Environment**, Claude responds with an **Allow Claude to work in a folder on your computer** card. The developer picks one folder when several are listed, turns on **Worktree** in the folder's options if it's a git repository, and clicks **Allow once**.

*Decision.* We use Option A when connecting from a terminal, because it covers every thread in that folder. Option B applies to the thread being approved, and we use it whenever the card appears for a repository that another thread may be using.